Kenji gave one project its own model ID so that its traffic could be mapped separately, and allowed only that ID. He turned on enforcement, yet the project's Claude Code sessions still opened on the usual default model.

On the Claude apps gateway, `enforceAvailableModels: true` isn't always enough. If a policy's `availableModels` list contains no alias (such as `sonnet`) and no built-in ID (such as `claude-sonnet-4-6`), sessions can keep starting on the built-in default. Kenji also has to set `model` to one of the listed IDs in that policy's `cli` block:

```yaml
managed:
  policies:
    - match: { groups: [restricted-projects] }
      cli:
        availableModels: [restricted-claude-opus-4-8]
        enforceAvailableModels: true
        model: restricted-claude-opus-4-8
        env:
          ANTHROPIC_DEFAULT_OPUS_MODEL: restricted-claude-opus-4-8
```

The custom ID is one that the `models` block of `gateway.yaml` defines. The `env` entry makes the `opus` alias and the Default option in `/model` resolve to that ID too.